**Pre-launch checklist for cache diagnostics**

Before shipping cache diagnostics, which compares consecutive Claude API requests to show why a prompt cache missed, confirm each item below.

**1. The platform offers it.** The feature is stable in two places: the Claude API, and Claude Models on Google Cloud (Anthropic managed).

**2. The model ID is supported.**

| Family | Supported IDs |
| --- | --- |
| Fable | claude-fable-5-2, claude-fable-5-1, claude-fable-5 |
| Mythos | claude-mythos-5-2, claude-mythos-5-1, claude-mythos-5, claude-mythos-preview |
| Opus | claude-opus-5-6, claude-opus-5-5, claude-opus-5, claude-opus-4-8, claude-opus-4-7, claude-opus-4-6, claude-opus-4-5-20251101 |
| Sonnet | claude-sonnet-5-6, claude-sonnet-5-5, claude-sonnet-5, claude-sonnet-4-6 |
| Haiku | claude-haiku-5-5, claude-haiku-4-5-20251001 |

**3. Every code path sends the `diagnostics` object.** Including it in a request is what opts that request in. The API saves a lightweight fingerprint under the response `id` for requests that carry the object and saves nothing for those that leave it out. If one branch of your client builds requests without it, the turn that follows has no stored fingerprint from that request to compare with. Check all the places where requests are assembled, including the first turn.

**4. The retention terms are understood.** Eligibility for zero data retention (ZDR) is qualified, and Covered Models are subject to restrictions. Neither your prompts nor Claude's outputs are stored. What does remain, briefly, is the fingerprint itself: cryptographic hashes and estimates of token counts, kept so that the next request can be compared against the previous one.